During a database outage, Tomás noticed that his support team's agent kept answering normally, although it is set up to copy transcripts to Postgres. He had expected it to fail, and he had also been planning to treat Postgres as the only place where conversations are written.

His Claude Agent SDK agent uses a `SessionStore` adapter, which copies session transcripts to shared storage such as S3, Postgres or Redis. `SessionStore` is a mirror and does not replace local storage. The write to local disk always happens first. When the copy to shared storage fails, the SDK emits `mirror_error` and the agent carries on uninterrupted.

Two things follow for Tomás. The container still needs local disk for its sessions, and a working agent is no proof that Postgres received the transcript, so `mirror_error` is the signal to watch.